Someone who wants to get training data ready and fine-tune a model by talking to Claude can do both through one marketplace listing. The work runs from bringing data in, through adapting, augmenting, translating or generating it, to starting training runs and watching them. The plugin that does this is called Adaption, and it works by connecting Claude to the user's own Adaption account.